# Worked Example: A Japanese Company Reviews Its Anthropic Invoice After April 1, 2026

An accountant at a corporation in Japan reviews an Anthropic invoice from May 2026. To keep the arithmetic simple, suppose the plan price is 100 units of the company's billing currency. This figure is illustrative and is not a real plan price.

**The total.** Japanese consumption tax (JCT) of 10% is added to all Anthropic plan prices for Japanese customers starting April 1, 2026. A May 2026 invoice falls after that date, so the tax applies:

- Plan price: 100
- JCT at 10%: 10
- Total: 110

**The currency.** The accountant notices that the company is billed in the same currency as before, which is correct, since JCT does not alter the billing currency. On the Tax Qualified Invoice (TQI), the JCT amount is shown in Japanese Yen (JPY).

**The issuer's status.** Next, the accountant wants to know whether the company can claim an input tax credit, a credit for consumption tax paid on a purchase. Anthropic has completed its registration as a qualified invoice issuing business, and that registration is what allows corporate customers to claim such credits. The company in this example is subject to consumption tax, so it qualifies.

**The check.** To confirm the registration, the accountant opens the National Tax Agency's "Qualified Invoice Issuer Publication Site" and checks T7700150134388, which is Anthropic's Qualified Billing Business Registration Number.